A recipe platform uses a Claude Managed Agents (beta) agent to retag its whole library. The developer's code publishes results when two things are true: the bulk job has ended and the session is idle. Occasionally it publishes before the agent has reacted to the job's end.

The bulk job is a dynamic workflow run. When a run ends, the server sends the agent an ending notice, and the agent takes a turn on it. Whether that has happened depends on which kind of idle the client sees. A `session.status_idle` whose `stop_reason` is `requires_action`, `budget_reached` or `retries_exhausted` says nothing about whether the agent has read the notice, so none of the three signals finished work, even with no run open.

The publishing step should inspect the stop reason. The session withholds an `end_turn` idle until the agent has read the notice, so completion is the first such idle with no run open.